A gardening advice chatbot cuts its replies off after "I'll check that for you." The rendering code assumes a reply is one stretch of text and quits when the first piece closes.

A streamed Claude Messages API response with the web search tool holds several content blocks, each identified by an `index`. In Anthropic's weather example on Claude Opus 5.6, index 0 is an introductory `text` block ("I'll check the current weather in New York City for you."). Index 1 is the `server_tool_use` block containing the search call, and index 2 is the `web_search_tool_result` block with the results. The answer begins in a `text` block at index 3, and blocks continue up to index 17.

All of these belong to one response. The chatbot should treat `content_block_stop` as the end of a single block, track blocks by `index`, and keep reading through to `message_stop`.